A per-message `output_config` lets a Claude API application change the effort level partway through a conversation without losing the prompt cache. Effort controls how many tokens Claude spends on a response. Claude Fable 5.1 and Claude Opus 5.5 support this per-message change. Claude Sonnet 5.6, Claude Haiku 5.5 and Claude Opus 5 support it as well, on supported platforms.